**Pairing Session: Taking Over an Old Files API Admin Tool in Java**

Priya has inherited a small Java tool that manages uploads in the Claude Files API. Tomás sits down with her.

**Priya:** Every request in here sends `files-api-2025-04-14`. Do I have to keep that?

**Tomás:** No. That's the beta header, and the Files API is out of beta. You can switch the tool to `client.files()` and send no beta header, provided the project is on Java SDK 2.56.0 or later.

**Priya:** Does the header affect anything the tool displays? It has a column for when each file expires.

**Tomás:** It touches exactly that. With the beta header on the request, the expiry field comes back only when the file was given an expiry. For expiry in Java, the recommended call is `client.files()` without the header.

**Priya:** And on that path, how do I read the value?

**Tomás:** Call `expiresAt()` on the file's `FileMetadata`, the object that an upload returns. You get an `Optional`. An empty one means the file has no expiry, so the column should handle that as an ordinary case.

**Priya:** The tool has four commands besides upload: show everything, inspect one, fetch one, remove one.

**Tomás:** Each has a matching method:

```java
client.files().list();
client.files().retrieveMetadata(fileId);
client.files().download(fileId);
client.files().delete(fileId);
```

**Priya:** What type is `fileId`?

**Tomás:** A `String`. `list()` covers files in general, and the other three each work on the one file that the ID names.

**Priya:** So my order of work is to check the SDK version, drop the header, point the commands at those four methods, and treat an empty `Optional` as "no expiry".

**Tomás:** That covers the tool.